The BusyCal plugin for Claude supports four kinds of work, according to its Claude marketplace listing. Users can search their events and tasks, check their availability, find free time, and create or update calendar items. All of these actions go through BusyCal on the user's Mac. The listing puts it this way: "Search events and tasks, check your availability, find free time, and create or update calendar items — all through BusyCal on your Mac."